Nadia has just compiled an MCP (Model Context Protocol) server and wants a quick look at it. Her habit has been to write a small JSON file describing the server each time, use it once, and delete it.

The MCP Inspector accepts an ad-hoc target for this case: one server named directly on the command line, with no catalog or config file. A local stdio server is given as a positional command, and a remote server is given as a URL with its transport:

```bash
mcp-inspector node build/index.js                              # stdio, positional
mcp-inspector --server-url https://api.example.com/mcp --transport http
```

Nadia uses the first form for her local build and the second once the server is deployed. An ad-hoc target replaces the file, so it cannot be combined with `--catalog` or `--config`.